The context window, the limited amount of text that Claude can work with at once, is drawn down by tool use on Claude Platform in two ways. Tool definitions, the schemas that describe each tool, occupy part of it. `tool_result` blocks, which carry a tool's output back to Claude, pile up in it as the conversation continues. An agent that runs for a long time, with a large set of tools or a large number of turns, can use up the available context while its task is still unfinished.